**SSH remote session fails: the installer doesn't include the programs**

When an SSH remote session in Claude Desktop on third-party (3P) ends with a message that the installer doesn't include the programs, check two things: the host's operating system and access to `downloads.claude.ai`. This failure appears if the host runs macOS or Windows and that address is blocked. The cause is the offline installer, which bundles the remote server and the Claude Code engine for Linux hosts only. Users in that situation should pick a Linux host.